**Giving an MCP server the arguments a user already filled in**

A prompt or URI template can have several arguments, and earlier choices are useful context when suggesting later ones. Suppose a user picked `python` for `language` and now types `fla` for `framework`. The Model Context Protocol (MCP) client's `completion/complete` request sends `"argument": {"name": "framework", "value": "fla"}` together with `"context": {"arguments": {"language": "python"}}`, and the server answers with `["flask"]`. Clients should pass earlier completions along this way. The optional name-to-value mapping that carries them is `context.arguments`.